Model Context Protocol (MCP) addresses the integration workload of connecting Claude to large services. GitHub shows the scale of the problem: it covers repositories, pull requests, issues, projects, and much more. Without MCP, a developer has to write, test, and maintain a schema and a function for every tool on their own server, including tools such as `get_repos()`, `create_repos()`, `search_issues()`, `create_issue()`, `update_issue()`, and `create_file()`. MCP moves that work to MCP Servers, which supply the tools already built.